**Q: If I leave `audience` out of my federation rule, the Claude API skips the audience check, doesn't it?**

It doesn't. When `match.audience` is omitted from a federation rule, the JWT's `aud` (audience) claim must still equal Anthropic's expected audience for that issuer. Setting the field overrides that default with your own value.

The comparison is an exact match against `aud`. If the JWT carries `aud` as an array, a match on any element counts. The value can be up to 1024 characters long.

Keep in mind that `audience` cannot be the rule's only matcher. The `match` object also needs at least one of `subject_prefix` (not a wildcard-only value), `claims` or `condition`.